**`claude_code_user_*` activity types**

Four Compliance API activity types that begin with `claude_code_user_` record changes to a user's Claude Code data on Anthropic servers. `claude_code_user_memory_updated` means synced private memory was updated or deleted. `claude_code_user_settings_updated` means synced settings were updated or deleted. `claude_code_user_plugins_updated` means the user's plugin selections, that is, which plugins are installed and enabled, were updated. `claude_code_user_marketplaces_updated` means plugin marketplace selections were updated.

```
GET /v1/compliance/activities?activity_types[]=claude_code_user_plugins_updated
```